**We attach a lot of MCP tools to our agents, more than they really use. Does that matter when we upgrade self-hosted Claude Managed Agents to 0.20.0?**

It matters for both cost and reliability. On 0.20.0, a model request can include up to 256 KiB more of the input schemas of MCP tools, the definitions of what arguments each tool accepts. Since that applies to each model request, MCP tools can cost you more than before.

The other risk is the context window. When a request overflows it, the session ends. Go through your agents before the upgrade and enable only the MCP tools that each one actually needs.